**Q: Jane is in our SCIM directory as jane.doe@, but she uses j.doe@ in Claude. It's the same mailbox, so shouldn't it match?**

It won't match. When an identity provider in a Claude parent organization is set to "Only people in its SCIM directory", a person's email address in Claude must be the one the directory lists. Another alias for the same mailbox, such as j.doe@ for jane.doe@, doesn't count.

Letter case is the one difference that doesn't matter, so Jane.Doe@ and jane.doe@ match. The directory here means the users and groups that identity provider syncs through SCIM. This setting belongs to multiple identity providers and split domains, which are in beta for parent organizations enrolled in centralized management, on Enterprise plans and Claude Platform.